Crop advisers chat with an assistant that queries a remote field-sensor server. The roadmap has two wishes: a tool set that stays fixed during a conversation, and field maps that the server draws as pictures. The app currently sends `mcp-client-2025-11-20`.

That header gives neither. The MCP connector (beta) joins the Messages API to remote Model Context Protocol (MCP) servers, and its beta header decides what is available:

| Beta header | Pinned tool lists | Images from tools |
| --- | --- | --- |
| `mcp-client-2026-11-21` | Yes | Yes, except images the API leaves out |
| `mcp-client-2026-09-15` | Yes | No |
| `mcp-client-2025-11-20` | No | No |

Both wishes together call for `mcp-client-2026-11-21`, sent as the only MCP beta header on a platform that accepts it. Connect only trusted servers, because an image reaches Claude before your code can inspect it and can contain text meant to steer Claude.